To say who it is without depending on anything established earlier on a connection, a Model Context Protocol (MCP) 2026-07-28 server SHOULD put its name and version into each result it returns. Specific configuration can turn this off, and the field is not required. Since the server reports the identity about itself and nothing in the protocol checks it, basing a security decision on it is a SHOULD NOT. The data is an `Implementation` object stored in the result's `_meta` metadata under the key `io.modelcontextprotocol/serverInfo`.